**WebFetch `offset` (Claude Agent SDK for TypeScript)**

`offset` is an optional field on the input of the WebFetch tool. Version 0.3.290 of the Claude Agent SDK for TypeScript added it. Its purpose is reading on through long pages: a WebFetch call that includes `offset` continues further into a lengthy web page. Because the field is optional, a WebFetch input without it is still valid.